A developer who needs standard features such as chat, share and participants, or who would rather not build a custom video interface, fits the case for a prebuilt Zoom web interface. So does one who needs an interface consistent with Zoom's own look, or who wants a complete video solution quickly. For each of these needs, the Zoom plugin's `ui-toolkit/web` skill in anthropics/knowledge-work-plugins points to the Zoom Video SDK UI Toolkit.